Through the Rate Limits API, a Claude Platform organization can read its current organization rate limits and workspace rate limits, and can set workspace rate limits programmatically. A workspace limit higher than the organization's is stored as given. Enforcement, however, uses the lower of the two values, so the workspace gains no capacity beyond what the organization has.